A meal-kit company's agent handles delivery changes, and in testing it finished sooner when the developer let Claude work harder on each step. A bigger Claude model also did well. The finance lead has set a ceiling on spend per handled request, and the developer's write-up shows only seconds. It needs a second column. On the Claude API, raising effort (the setting for how many tokens the model spends) and moving to a larger model are both latency levers that cost money. For each option, the developer should work out what it adds per task on the eval and count that amount against the application's cost limit. An option that saves time but pushes the cost per task past the ceiling doesn't qualify, while one that fits under it can be weighed on its seconds and its quality score.